What if a person has an active session in your product and Claude's request to your connector also contains `idp_hint=claude`? The login wins, because your authorization server tests for it before the parameter and tests for the parameter before the case where neither applies. That person skips to your permission screen, the page for approving a client's access, unless you opt to handle them as logged out. In sign-up with Claude, a Beta Service, this step is named "Choose what happens first".